# Troubleshooting MCP tools and long waits in Claude Managed Agents

**"My application never receives the agent's MCP tool calls."**
That is how an MCP toolset works. It points the agent at an external Model Context Protocol (MCP) server, and the agent calls that server from inside the sandbox. Anthropic proxies the call, the server answers, and the agent carries on with no round-trip through your code.

**"I pointed an MCP toolset at a service on our private network."**
An MCP toolset suits a service that is reachable over the public internet with a bearer token. For something reachable only from inside your own network, switch to a custom tool.

**"The agent lists the MCP server, but the user's credential is not being used."**
Check two things. First, credentials are wired at session creation, not in the agent definition, so `sessions.create` must receive `vault_ids=[vault.id]`, where the vault is that user's credential container. Second, each credential in a vault pairs an MCP server URL with a token, and the API looks up the matching URL on every tool call. Compare the credential's `mcp_server_url` with the URL in the agent's server list (Python SDK):

```python
mcp_servers=[
    {
        "type": "url",
        "name": "github",
        "url": "https://api.githubcopilot.com/mcp/",
    }
]
```

The agent never sees the token itself, so asking the agent about it will not help.

**"My server holds a connection open while a reviewer decides."**
Streaming keeps an HTTP connection open during human review, which does not scale and does not survive process restarts. Register a webhook in the Console on `session.status_idled`, which fires when the agent is done or is waiting on a tool result, and drive the human-in-the-loop step from that handler. A `session.budget_reached` webhook is available too.